**Q:** Our admin customized the text people see when Inference hooks block them. Does the compliance feed show what that text was?

**A:** Yes. In the Claude Compliance API activity feed (`GET /v1/compliance/activities`), find the `inference_hooks_config_updated` activity and read `deny_message`. It holds the administrator-written text shown at the end of the error message when the organization's Inference hooks policy blocks a request, as configured after that change.

Two values need care. `null` means that the built-in default message is in effect. An empty string means that the administrator configured an empty message, and in that case no text is appended to the error. Keep `null` and `""` separate in your parser, because they describe different configurations.